**Q: I assumed users have to spell out every tool argument, like "is_public: false". Is that right, or can Claude work it out from ordinary wording?**

The test run in the Claude Cookbook Pydantic tool use recipe (April 12, 2024, Python, with the code's model set to `claude-opus-5-5`) showed Claude inferring a parameter from natural language. The user asked to save a "private note" with the text "Remember to buy milk and eggs.", the author John Doe (johndoe@gmail.com) and priority 4, never mentioning `is_public`. Claude called the `save_note` tool with this input:

```python
{'note': 'Remember to buy milk and eggs.', 'author': {'name': 'John Doe', 'email': 'johndoe@gmail.com'}, 'is_public': False, 'priority': 4}
```

Its printed reasoning said that a "private note" meant `is_public` should be false. The note text, author details and priority came directly from the request.